Students upload a textbook chapter, and a study app has Claude write quiz questions from it. Whenever a question is graded wrong, the developer digs through folders to find which chapter went in.

In the eval report of the `/claude-api hillclimb` workflow, a file that goes into a case is an input artifact. It belongs on that case's row in `results.jsonl`, the file with one line per case per repetition. The eval runner adds an `attachments` key to the row:

```json
"attachments": [{"kind":"pdf","ref":"baseline/inputs/case_3.pdf","alt":"source doc"}]
```

Here `kind` gives the type, `ref` is the file path relative to the flow root (the directory that holds `baseline/`), and `alt` is an optional description. The full report viewer renders the chapter above the first user turn, so the input appears before the conversation. The lite report doesn't render it, and the file is opened directly from its `ref`.